**`sentence_buffer = sentences[-1]` in the sentence-by-sentence voice pattern**

This Python line comes from the Claude Cookbook notebook "Low latency voice assistant with ElevenLabs" (published November 24, 2025). As `claude-haiku-5-5` streams its reply, text accumulates in `sentence_buffer`. When punctuation appears, the buffer is split, every element except the last goes to ElevenLabs text-to-speech as a complete sentence, and this line carries the last element into the next round.

```python
sentence_pattern = re.compile(r"[.!?]+")
sentence_buffer = ""

# inside the anthropic_client.messages.stream(...) block
for text in stream.text_stream:
    sentence_buffer += text
    if sentence_pattern.search(sentence_buffer):
        sentences = sentence_pattern.split(sentence_buffer)
        for i in range(len(sentences) - 1):
            complete_sentence = sentences[i].strip()
            # synthesize complete_sentence if it is not empty
        sentence_buffer = sentences[-1]
```